**We use a credential helper with Claude Desktop. Is there a timeout I can set, and can the helper be run again to refresh silently?**

There is a managed configuration key for each. `inferenceCredentialHelperTimeoutSec` is an integer for the credential helper timeout, added in Claude Desktop v1.8089.0 (2026-05-19). `inferenceCredentialHelperSilentRefreshEnabled` is a boolean that re-runs the helper for silent refresh; it came later, in v1.10628.0 (2026-06-02).

Those names are for MDM deployment by plist or registry. In JSON for local-file or bootstrap remote configuration, both have shorter names under `inference.credential`. Substitute your own integer for the placeholder:

```json
{
  "inference": {
    "credential": {
      "timeoutSec": "<integer>",
      "silentRefreshEnabled": true
    }
  }
}
```